**Finding which subagent wrote a message in the TypeScript Agent SDK**

To attribute an `SDKAssistantMessage` to a subagent, use the identifier that also appears as `task_id` on that subagent's task events, including `task_started`. Resuming the subagent leaves this identifier unchanged. If one subagent spawns another, messages from the inner one carry the inner one's identifier. A message from the main thread carries none. On Agent SDK v0.3.292 or later, the identifier is found in the optional `agent_id` field.

```typescript
if (message.type === "assistant") {
  const author = message.agent_id ?? "main thread";
}
```